# Briefing: how the modules of the scientific-problem-selection skill are routed

**Subject.** The scientific-problem-selection skill in the bio-research plugin of Anthropic's `anthropics/knowledge-work-plugins` repository is a conversational framework for choosing scientific problems systematically. Its stated basis is the 2024 Cell paper by Fischbach & Walsh, "Problem choice and decision trees in science and engineering". The framework is divided into numbered modules, and the user's entry point determines which ones Claude is instructed to apply.

**New ideas.** A pitch runs through Skill 1 (Intuition Pumps) to refine and strengthen the idea, Skill 2 (Risk Assessment) to identify and manage project risks, Skill 3 (Optimization Function) to define success metrics, and Skill 4 (Parameter Strategy) to decide what is fixed and what stays flexible.

**Current problems.** Troubleshooting uses Skill 5 (Decision Tree Navigation) for planning decision points and moving between execution and strategic thinking. Skill 4 reappears here, with the advice to fix one parameter at a time and let others float. Skill 6 (Adversity Response) frames problems as opportunities for growth, and Skill 7 (Problem Inversion) supplies strategies for getting around obstacles.

**Strategic questions.** In this option Claude selects the modules most appropriate to the question. Skills 1-4 serve the planning of future projects, and Skills 5-7 serve the navigation of current ones. Skill 8 handles communication and synthesis, while Skill 9 covers comprehensive workflow orchestration.

**Where the detail lives.** The main file points to a `references/` folder for detailed guidance. Files in it include:

```
references/01-intuition-pumps.md
references/02-risk-assessment.md
references/03-optimization-function.md
references/04-parameter-strategy.md
references/05-decision-tree.md
references/06-adversity-planning.md
references/07-problem-inversion.md
```

The file for Skill 6, Adversity Response, is the one named `06-adversity-planning.md`.